The `<is_correct>` tag carries the verdict in the end-to-end evaluation of the Claude Cookbook's retrieval augmented generation (RAG) guide, published July 2, 2024. A Claude model acting as judge compares each generated answer with a reference "correct answer" and replies in XML. The outer `<content>` element holds an `<explanation>` with the judge's reasoning, followed by `<is_correct>` set to `true` or `false`. Claude 3.5 Sonnet was the judge in the recorded run. A reply has this shape:

```xml
<content>
<explanation>The Generated Answer is correct...</explanation>
<is_correct>true</is_correct>
</content>
```